Enterprise Data Controls gives extra control to a workspace that is eligible for Enterprise Frontier Safeguards (EFS, in beta) but uses Anthropic-managed storage instead. You can use a customer-managed key (CMEK). On Claude Platform, meaning the Claude API set up in the Claude Console, you can also turn off Anthropic Human Review. Anthropic continues to store the Sealed Safety Data (encrypted prompts, responses, and model reasoning), so the setup counts as neither EFS nor Zero Data Retention (ZDR).